# Worked example: limiting what Code Mode code searches and exports

A developer turns on Code Mode, the experimental Claude Code feature in which Claude writes JavaScript that makes tool calls. The project has a `secrets` folder, file searches are currently checked by `Bash` rules, and sessions export OpenTelemetry data.

**Step 1: cover the search tools.** The `Bash` rules miss searches made with `Grep` and `Glob`, which code can use by default without running a `Bash` command. The developer has three options: a `PreToolUse` hook with the matcher `Grep|Glob` that reads `pattern` and the optional `path`, `deny` rules that remove both tools, or `ask` rules that require approval. The developer picks approval.

**Step 2: restrict the folder.** For a path, the rule to write is a `Read` deny rule, used in place of a `Grep` or `Glob` path rule. The developer also checks what `Read` rules cover.

```json
{
  "permissions": {
    "ask": ["Grep", "Glob"],
    "deny": ["Read(./secrets/**)"]
  }
}
```

**Step 3: inspect the code itself.** `REPL` is the tool that runs the JavaScript. A `PreToolUse` hook that matches `REPL` finds the code in `tool_input.code`.

**Step 4: review the telemetry settings.** Code can read much more than it shows Claude. If the backend shouldn't receive what calls from code return, the developer leaves `OTEL_LOG_TOOL_CONTENT` unset. `OTEL_LOG_TOOL_DETAILS`, `OTEL_LOG_RAW_API_BODIES`, `OTEL_LOG_ASSISTANT_RESPONSES`, and `OTEL_LOG_USER_PROMPTS` then stay unset too, since each can send parts of that output.